`session token rejected` is a state that Claude Code's `/mcp` panel can show for a claude.ai connector (an MCP server added in claude.ai); the connector's detail view may read `claude.ai rejected the session token`. It means claude.ai refused the token from your Claude Code login. The connector's own authorization in claude.ai was not the thing refused, so authorizing it again leaves the state in place. Sign in again first, then reconnect the connector from the MCP panel:

```text
/login
/mcp
```